**Paying full price to resend the same material every turn**

Sofia built a tool-using agent for a veterinary supply company with the Anthropic Python SDK. Each turn of the loop resends the same instructions and tool definitions, and she suspects she pays full input price for them repeatedly.

Prompt caching on the Claude API lets later turns reuse tokens instead of reprocessing them. The agent code in the Claude Cookbook guide "Cost Optimization on the Claude API" (August 9, 2026) switches it on for a request by passing `cache_control={"type": "ephemeral"}` as a top-level parameter of the Messages create call, next to `model` and `messages`:

```python
r = client.messages.create(
    model=MODEL,
    max_tokens=4096,
    system=system,
    tools=TOOLS,
    messages=messages,
    cache_control={"type": "ephemeral"},
)
```

Here `MODEL` is her model ID and `TOOLS` her tool list. The guide keeps this behind a `cache` flag, so Sofia can likewise compare cost per task with caching on and off.